**Design note: adopting Claude Haiku 5.5 for a classification service**

*Decision.* The service will classify incoming messages with Claude Haiku 5.5, which is built for high-volume, latency-sensitive tasks of this kind.

*Lifecycle.* The model's status is Active (latest), with a release date of October 7, 2026. Anthropic commits to retiring it no sooner than October 7, 2027. We treat that date as the earliest possible retirement and will recheck the lifecycle status before it arrives.

*Hosting.* We start on the Claude API with the ID `claude-haiku-5-5`. Six other platforms carry the model if we move: Amazon Bedrock, Amazon Bedrock (bedrock-runtime), Claude Platform on AWS, Microsoft Foundry, and Claude Models on Google Cloud in both its Google managed and Anthropic managed forms. The model ID stays in configuration because it changes on Bedrock, to `anthropic.claude-haiku-5-5` on Amazon Bedrock and `global.anthropic.claude-haiku-5-5` on the bedrock-runtime option. The remaining platforms use the same ID as the Claude API.

*Thinking.* Claude Haiku 5.5 ships with adaptive thinking switched on, which means that the model judges whether a message calls for thinking and how much to spend on it. Our influence over that depth is the `effort` parameter. We begin with the Claude API default of `medium` and will compare levels on a labeled sample, since thinking effort is one of the factors in actual latency.

*Request shape.* The request builder sends no `temperature`, `top_p`, or `top_k` values for this model, because Claude Haiku 5.5 requests should omit them.